**Q: I manage a team. I assume UKG Bryte in Claude only shows my personal leave balance and nothing about my team's time off?**

That assumption is mistaken. UKG Bryte, the Claude marketplace plugin for UKG HR and workforce data, reads time-off information at two levels. For an individual user, it reads time-off balances, accrual history and the status of time-off requests. For managers, it also reads team balances, team requests and team time-off schedules. A manager can therefore check their own remaining leave and also look at when team members are scheduled to be off. In both cases the plugin uses the person's own UKG sign-in and shows only what their UKG permissions allow.